Deciding in advance which attendee goes into which Zoom breakout room is possible when the meeting is created, but opening those rooms is not automatic: the host has to do it by hand once the meeting starts, because Zoom has no REST API for auto-opening rooms. The Zoom plugin for Claude documents this limitation in its Breakout Rooms reference. The assignment itself goes inside the request's `settings`, with the feature enabled and each room given a name and participant email addresses:

```json
"breakout_room": {
  "enable": true,
  "rooms": [
    {
      "name": "Team Beta",
      "participants": ["user3@example.com", "user4@example.com"]
    }
  ]
}
```

That `settings.breakout_room` object is sent with `POST /v2/users/{userId}/meetings`.